Like most of his config files, Marek's Claude Code settings were going to be annotated. He is a systems administrator who leaves a note above every line so that he remembers why it's there, and he drafted his `~/.claude/settings.json` with `// Vim keybindings in the prompt` above one of the keys.

That draft needs fixing before he saves it. Claude Code doesn't accept comments in a settings file, so `settings.json` must be valid JSON with no comments. Marek removes the `//` lines and saves only keys and values:

```json
{
  "editorMode": "vim",
  "spinnerTipsEnabled": false
}
```

The same care applies when he copies from the example settings in Claude Code's documentation. Each example has two tabs. The one labeled **What each key does** has comments and is for reading. The one labeled **Copyable settings file** is valid JSON that he can paste as is.